A solar-installation company caps what each quote-preparation session on Claude Managed Agents may spend, and it wants one text to the sales lead when a session stops at that cap. The budget amount is in cents, so "500" is $5.

The webhook `session.budget_reached` fits: it reports that the session reached its budget and paused, and it fires at most once for each budget value. The same pause can show up under other types. `session.status_idled` covers a session paused at its budget as well as one waiting for input, and in a multiagent session `session.thread_idled` fires for a child thread (a subagent's thread) paused because the session hit its cap.

Send the text from `session.budget_reached` only. An endpoint can still receive one event more than once, so deduplicate on the top-level event `id`.